The single agent loop kit is a starter kit from Anthropic, published in the GitHub repository anthropics/single-agent-loop-kit under the Apache-2.0 license. It helps move a multi-agent system, meaning a router or orchestrator placed in front of specialist subagents, toward one agent loop that loads skills and tools on demand. The repository is labeled a reference implementation: it is not maintained and is not accepting contributions.